**File checkpointing errors in the Claude Agent SDK**

`No file checkpoint found`, `File rewinding is not enabled` and `ProcessTransport is not ready for writing` are Claude Agent SDK errors that belong to the file checkpointing feature. The third one does not mention checkpoints in its text, but it is diagnosed with the other two. Two more symptoms have the same home: checkpointing options that are not recognized, and user messages that come without UUIDs.